Tom maintains an internal inventory of Claude Code credentials. His sync job marks a credential dead whenever its identifier shows up in a revocation record, and it has just marked one dead that was never itself revoked.

The Claude Compliance API's `claude_code_credential_revoked` activity, returned by `GET /v1/compliance/activities`, has two identifier fields with different meanings. `jti` holds the unique identifier, in canonical form, of a credential that was revoked along with its delegates, the credentials delegated from it. `delegating_jti` marks a chain revoke: every credential delegated from the named one was revoked, while the named credential itself was not. Tom's job was treating both fields alike. It should mark the named credential and its delegates dead when the identifier is in `jti`, and mark only the delegates dead when it is in `delegating_jti`. Both fields are optional and can be null.